**`deny_message`**

`deny_message` explains to the agent why you refused a tool call in Claude Managed Agents (beta). It is a field of the `user.tool_confirmation` event, written `denyMessage` in Java and PHP and `DenyMessage` in C# and Go. The denied tool does not run. The agent receives a tool result stating that the call was rejected, with your text included.

```json
{
  "type": "user.tool_confirmation",
  "tool_use_id": "sevt_011CZkZcNqT9bT4Xuw6Zr3Mo",
  "result": "deny",
  "deny_message": "Do not create issues in the production project. Use the staging project."
}
```